# Side by side: `cloud` and `self_hosted` environments in Claude Managed Agents

The environment of a Claude Managed Agents agent decides where its tools execute. With `cloud`, Anthropic provisions a sandboxed container for each session (one run of the agent). With `self_hosted`, the tools execute on a worker that the developer operates. Anthropic runs the agent loop in both cases.

| | `cloud` | `self_hosted` |
|---|---|---|
| Where tools execute | Anthropic's per-session container | Your own worker |
| When it fits | Simple jobs, and any job without a self-hosting signal | Jobs showing one of the three signals below |

Any one of these signals points to `self_hosted`:

1. The tools have to run on your own infrastructure.
2. Secrets cannot leave that infrastructure.
3. The job depends on binaries or data that the cloud container won't have.

An agent that formats spreadsheets shows none of them and belongs on `cloud`. An agent that calls an in-house simulator binary installed only on your machines shows the third.

**On Claude Platform on AWS**, self-hosting changes in two respects. The worker authenticates with IAM where it would otherwise use an environment key, and sessions there cannot attach memory stores.

**Before creating either kind**, look at what already exists. An environment is not tied to a single agent, so a suitable one may be ready to reuse.

**Networking is a separate choice** for an environment, and it should be written out explicitly and not left to the API default. Start from `limited` and allow only what the job needs. Reserve `unrestricted` for an agent whose target hosts are impossible to enumerate beforehand.